**`name` and `description` frontmatter: what gets pre-loaded**

The `name` and `description` fields in the YAML frontmatter of an Agent Skill are its metadata. At startup, these two fields from all Skills are loaded into Claude's system prompt. The rest is handled differently: Claude reads `SKILL.md` and any other files of the Skill from the filesystem on demand, using bash Read tools, at the point when it needs them. Metadata is pre-loaded, and file contents are not.